Context that Anthropic's security team would have missed sometimes came to light on investigation paths the team would not have prescribed. Claude often took such paths once it had tools and a goal in place of a rigid sequence of steps, according to Jackie Bow, technical lead for Anthropic's Detection Platform Engineering team. She was describing CLUE, short for Claude Looks Up Evidence, a detection and response platform whose headline metrics Anthropic says came from Claude Sonnet and Opus models.